**Troubleshooting: the `anthropic-skills` row dropped**

*Symptom.* A report built on the Claude API's beta endpoint `GET /v1/organizations/analytics/plugins` shows falling numbers for the row whose `plugin_name` is `anthropic-skills`, yet members say that they use skills as much as before.

*What the row measures.* In most cases `anthropic-skills` is not a plugin that anyone chose to install. It gathers use of the skills that the Claude desktop app adds to some of the Cowork and Claude Code sessions it runs, such as the built-in skills from Anthropic and those enabled on a member's account.

*A cause to check.* Skills used in chat or in cloud sessions almost never add to this row. If work moved to chat or cloud sessions, the row can shrink while real skill use holds steady. One such move can follow when the organization turns on Chat and Cowork unified, meaning Cowork's features inside claude.ai chat.

*How to look closer.* Splitting the row by product surface shows which surface the recorded activity belongs to. This request needs a key with the `read:analytics` scope:

```http
GET /v1/organizations/analytics/plugins?date=2026-03-10&filter[]=plugin_name:anthropic-skills&group_by[]=product
```

Each grouped row carries its `product` value as an additional field, and further pages come through `next_page` just as in an ungrouped response. Only `chat_cowork_unified`, `claude_code` and `cowork` exist as `product` values here, because those are the only surfaces with plugin attribution. A `product` filter accepts `chat_cowork_unified` only where Chat and Cowork unified is available. The `group_by[]` parameter also supports `rbac_group_id` and `user_id`, takes up to 100 entries, and answers any other dimension with a 400 error.

*Resolution.* Move the skill trend to the analytics `/skills` endpoint, which is meant for tracking skill use.